**An agent's history is too long: two API features to pick from**

The right feature depends on what should shrink. If old tool results are the bulk to clear, choose context editing. If older turns should collapse into a summary while the latest turns retain their thinking, let the Claude API produce the summary, delete the messages it covers, and begin `messages` with the block the API returned. That block is a compaction block, and the feature is on-demand compaction. For Claude models with preserved thinking, the recent thinking survives only under compaction's conditions for kept thinking.